**My plugin's MCP server keeps answering 401. Where do I look?**

For a 401 Unauthorized response from an MCP server used by a Claude Code plugin, the plugin-dev toolkit's MCP authentication reference gives four checks. First, confirm that the token is set correctly. Second, verify that it hasn't expired. Third, check that the token has the required permissions. Fourth, make sure the header format is correct. With a Bearer token, a correct header carries the `Bearer` prefix, as in `"Authorization": "Bearer ${API_TOKEN}"`, and running `echo $API_TOKEN` shows whether the environment variable behind it has a value.